**Q: I'm adding a row to a Notion database through the API. I assume I pass the database's ID as the parent, right?**

That's the wrong ID. A row is a page, and the Notion API reference in the notion-api skill of Anthropic's claude-tag-plugins repository says to use a `data_source_id` parent when creating rows:

```json
{"type": "data_source_id", "data_source_id": "..."}
```

A database is a container, and each of its data sources owns a schema and rows. To find the ID, call `GET /databases/{id}` and read `data_sources[].id`. Then send this object as `parent` in the body of `POST /pages`. A page that carries this parent type is a database row.